**Q: Isn't `anthropic-beta` specific to Anthropic's own API? I expected the hosted cloud versions of Claude to ignore it.**

It reaches well beyond the Claude API. The same header carries beta names on these platforms too:

- Claude in Amazon Bedrock, on its `bedrock-mantle` endpoints
- Claude in Microsoft Foundry
- Claude Models on Google Cloud, both Anthropic managed and Google managed
- Claude Platform on AWS

You don't need to translate names, because a beta is called the same thing wherever it is accepted. Acceptance varies, though, and a given platform may not take a given beta.

Two details need care. The Google managed variant reads only one `anthropic-beta` header, so put multiple names in it separated by commas. Amazon Bedrock's InvokeModel API doesn't use the header and reads an `anthropic_beta` array from the request body.